`data` and `next_page` are the two top-level fields of a successful (200) JSON response from List Academy Enrollments, a beta Claude API endpoint at `GET /v1/organizations/academy/enrollments`. The `data` field is an array of enrollment objects, each showing a member's progress in one Claude Academy course. The `next_page` field is a string or null, and its token is sent as the `page` query parameter to retrieve the following page. The endpoint requires an Admin API key with the `read:academy` scope and is for Claude Enterprise organizations only, not Claude Platform (Claude Console) organizations or organizations with HIPAA readiness enabled.